Tomás maintains three internal MCP (Model Context Protocol) servers at a game studio: one for builds, one for bug reports and one for art assets. He has started sketching a home-made proxy that would decide which server each request from Claude belongs to and refuse requests aimed at addresses they should never reach.

The MCP Gateway in MCP Tunnels (private beta) handles those jobs. Anthropic provides the gateway, and Tomás deploys it on his side of the connection. It terminates the inner TLS layer that encrypts traffic from Anthropic's backend. It validates upstream IP addresses to help prevent SSRF attacks, a form of request forgery. It also routes each request to the correct MCP server according to the subdomain, so his three servers can be told apart by the subdomain that a request uses.